**Extension and local MCP policy keys in Claude Desktop**

`isDesktopExtensionEnabled`, `isDesktopExtensionDirectoryEnabled` and `isLocalDevMcpEnabled` are Boolean policy keys for Claude Desktop that Team and Enterprise administrators can set. The first enables or disables extensions, the second enables access to the extension directory, and the third enables local MCP servers. All three default to true. On the Enterprise plan they are also available in Organization settings (beta). On Windows, a DWord of 1 enables one machine-wide:

```powershell
Set-ItemProperty -Path "HKLM:\SOFTWARE\Policies\Claude" -Name "isLocalDevMcpEnabled" -Value 1 -Type DWord
```